**Doesn't an explicit rule against cleanups override a general statement about ownership? I'd assume the stricter line wins with Claude Fable 5.2.**

Anthropic's tests showed otherwise. They combined a scope limit with the code ownership sentence, placing the limit earlier in the same prompt:

```text
No drive-by refactors, renames or cleanups
```

```text
You are the owner and long-term maintainer of this codebase, and its design is up to you.
```

Claude Fable 5.2 still consolidated duplicated code in more than half of those runs, so the scope rule did not cancel the ownership sentence. Where the user owns the code and wants minimal changes, leave the ownership sentence out of the prompt instead of trying to counterbalance it with a restriction.